The WeInc plugin, listed in the Claude marketplace under Websites, is made by a developer also named WeInc. Its developer tier is Verified. In the marketplace, a Verified plugin is one that comes from a developer whose identity Anthropic has verified, so the label on this listing refers to Anthropic having confirmed who the WeInc developer is.